A finance analyst asks the engineering operations lead for a spreadsheet showing what automated code reviews cost for each repository last quarter. The lead administers Code Review and would like to hand over a file instead of copying figures by hand.

The Claude Code 2.1.323 changelog announced a Download CSV button in Code Review admin settings. It exports review costs per repository, and it offers two choices. The time breakdown can be by month, week or day. The coverage can be one repository, one GitHub organization or all.

For the analyst's request, the lead opens Code Review admin settings, chooses the monthly breakdown for all, and uses Download CSV. If a single repository's cost looks unusual, a second export by day for that repository gives finer detail.